**Bookkeeping fields after swapping providers**

*We're running a side-by-side of two vendors with the same OpenAI Python client. A colleague warned me that Claude leaves the envelope fields blank, including why generation stopped. True?*

Your colleague is mistaken about most of the envelope. The Claude API's OpenAI SDK compatibility layer fully supports four top-level response fields, `id`, `object`, `created` and `model`, plus `finish_reason` and `index` on the choice. For a `response` returned by `client.chat.completions.create`:

```python
choice = response.choices[0]
print(response.id, response.object, response.created, response.model)
print(choice.index, choice.finish_reason)
```

The warning may come from neighboring metadata that really is blank: `system_fingerprint` and `service_tier` are always empty in this layer.